**Retrying after a dropped connection**

A video-editing startup's worker was sending review findings to Anthropic when the network dropped. The developer can't tell whether the request landed and worries about submitting twice. He also knows that a teammate sometimes answers these reviews by file.

With the Safety Cases API (beta), the first response to a Safety Case is the one that Anthropic counts, whether it came through the API or as a file. What happens afterward depends on what is sent:

* **The same response again** returns 200 and changes nothing, which makes a retry safe.
* **Any other valid response to a closed Safety Case** returns a 400 error whose `error.details.error_code` is `case_closed`.

The worker should store its request and resend it unchanged after a failure. If it sees `case_closed`, the case is already closed and this response wasn't counted, so he should check whether the teammate's file arrived first.